With `/v1/tunnels` on the Claude API as its successor, the older Admin API route for archiving an MCP tunnel certificate has a limited life. Anthropic will remove it once a migration window ends. The route affected is the beta Archive Tunnel Certificate endpoint, `POST /v1/organizations/tunnels/{tunnel_id}/certificates/{certificate_id}/archive`. A team that still calls it should treat the window as time for migrating, and a team starting a new integration should use `/v1/tunnels` from the outset.